**Q: My script treats any non-null Claude Tag channel setting as one the channel set itself. That's a safe test, isn't it?**

It isn't the test to use. For a Slack channel, you tell the channel's own value from an inherited one by its source, not by whether it is null. With `include_inherited=true`, `settings` holds what applies in the channel, so a non-null value may have come from a level above it.

Read the `sources` field instead, which names the settings level each value comes from. In Anthropic's beta API, both Get Slack Channel (`GET /v1/organizations/claude_tag/slack_channels/{id}`) and Get Slack Workspace (`GET /v1/organizations/claude_tag/slack_workspaces/{id}`) return `sources`, with or without `include_inherited`.